Claude on Amazon Bedrock is Claude served by Amazon Web Services (AWS). Because AWS does the serving, it stays the sole data processor. Anthropic's webinar "Enterprise Transformation with Claude on AWS: Paths to Production" says this matters in three situations: regulated industries, strict data residency (rules about where data is kept), and workloads isolated in a VPC, or virtual private cloud. It is one of four paths to Claude on AWS that the webinar presents.